Four hundred sales and finance employees are about to get Claude, and none of them has ever opened a terminal. Their IT lead needs to write a short note on how they will log in and how often.

In-app AWS sign-in, set with the four `inferenceBedrockSso*` keys in Claude Desktop on third-party inference (3P) with Amazon Bedrock, suits users without AWS tooling. On first launch, the app presents a **Sign in with AWS** page. The user approves in the browser, and the app then closes that page. The next sign-in comes when the IAM Identity Center access portal session expires, which is after 8 hours by default and can be configured up to 90 days. The prompt appears inside the app, so nobody needs a terminal.